**Is the verification result from the Agent SDK Dev plugin just a pass or a fail?**

No, there are three possible outcomes. When the verification agents of the Agent SDK Dev plugin finish checking a Claude Agent SDK application, they assign an overall status of PASS, PASS WITH WARNINGS or FAIL. The status also doesn't arrive alone. It comes with specific recommendations, and those recommendations reference the official SDK documentation, so you can look up the guidance behind a suggestion. The verification agents are the part of the plugin that reviews an application's installation, setup, usage patterns, imports, error handling and documentation.